A gardening coach app remembers each user's plants, looks up frost dates online, and computes planting calendars. Its request builder attaches a stack of opt-in headers added during 2025, and nobody recalls which ones still matter.

Several Claude API tool features dropped their beta header requirement in February 2026, so much of that stack can go:

- **February 5, 2026:** fine-grained tool streaming, on every model and platform.
- **February 17, 2026:** the code execution tool, web fetch tool, memory tool, tool search tool, and tool use examples.
- **Also February 17, 2026:** the web search tool and programmatic tool calling were listed as available with no beta header.

The developer can match each header to its feature and delete those covered above. Headers for features outside this list should be checked separately before removal.